**Inputs, subjects and outputs of the Signals AI MCP Server, compared**

The Claude marketplace listing for Revvity Signals AI describes its server, the Signals AI MCP Server, through several short lists. They are easy to confuse, because each concerns scientific information, but they answer different questions.

| Question | What the listing names |
|---|---|
| What does the server combine? | Foundation-model reasoning and trusted scientific intelligence |
| Where does that intelligence come from? | Signals, ChemDraw, BioDesign and related scientific systems |
| What can a user interact with in natural language? | Experiments, compounds, sequences, materials and scientific results |
| What can be generated? | Insights, summaries, reports, comparisons and recommendations |
| What grounds the generated output? | Trusted scientific data, provenance and workflow context |

The second and third rows separate systems from content. ChemDraw and BioDesign are systems that supply scientific intelligence to the server alongside Signals. Compounds and sequences, by contrast, are among the subjects that a user works with through natural language.

The last two rows mark the line that the listing draws between search and generation. Revvity Signals AI is said to go beyond search, producing new material such as a report or a recommendation. The listing pairs that claim with a statement about grounding: the material rests on scientific data that it calls trusted, together with provenance (where the data came from) and workflow context. All of these descriptions are the listing's own claims.